"Server message" is a row that Claude Code 2.1.329 added to a server's page in `/mcp`. When a remote HTTP MCP server refuses the connection, the row displays the JSON-RPC error message from that server. A second new row in the same release, "Marketplace auto-update" in `/status`, names the managed marketplaces that get no automatic updates and gives the reason.